**Q: Which Claude model IDs are supported for fallback with fast mode? Opus only?**

A: Twelve models across five families are listed:

- **Fable:** `claude-fable-5-2`, `claude-fable-5-1`, `claude-fable-5`
- **Mythos:** `claude-mythos-5-2`, `claude-mythos-5-1`, `claude-mythos-5`
- **Opus:** `claude-opus-5-6`, `claude-opus-5-5`, `claude-opus-5`
- **Sonnet:** `claude-sonnet-5-6`, `claude-sonnet-5-5`
- **Haiku:** `claude-haiku-5-5`

The speed of a given attempt is a separate matter. In server-side fallback, where the Claude API tries another model after a refusal, an entry without `speed` runs fast only if the request sets `speed: "fast"`, you have fast mode on that model, and its fast mode rate limit has room. Otherwise the attempt runs at standard speed.